**A team lead asked me why she can't put our cost code on her Cowork session. Where is that controlled, and who can change it?**

It is controlled per tag on the tags page in claude.ai, at https://claude.ai/admin-settings/tags. Each tag has a **Chats and sessions** setting, and an owner of the organization sets it to **Optional** or **Required**. With either value in place, members can add the tag to a chat or session that isn't in a project, including Claude Code and Cowork sessions.

Those chat and session tags can then be counted in Usage and Cost Analytics API reports, a beta feature for eligible Claude Enterprise organizations.